# Code review: a tool marked as an MCP App entry point in Claude

A developer wants people to open a remote connector's MCP App from Claude's Artifacts page, so they marked a tool as a global entry point. The submitted `tools/list` entry:

```json
{
  "name": "studio__open",
  "title": "Example Studio for Claude",
  "description": "Open Example Studio.",
  "inputSchema": { "type": "object" },
  "_meta": {
    "openai/ui": { "entrypoints": [{ "type": "global" }] }
  }
}
```

**`_meta` is incomplete.** The `openai/ui` key comes from the OpenAI MCP extensions, and a tool first written for another host may declare it alone. Claude also needs `ui.resourceUri`.

**`name` is risky.** `studio__open` has two underscores in a row. That pattern, two consecutive dots, or a dot beside an underscore all cause the same problem: Claude lists the app, but opening it from the entry point can fail.

**`title` needs an edit.** Setting one is right, since Claude displays it with the connector's name. It should stay within 60 characters and omit both Claude's name and Anthropic's name.

**Keep inputs optional.** Any input added later should be optional, and the app should show a useful starting state for arguments of `{}`. Claude can pick a value for an optional input itself, so the code shouldn't read a supplied value as proof of what the user chose.

The corrected entry:

```json
{
  "name": "open_studio",
  "title": "Example Studio",
  "description": "Open Example Studio.",
  "inputSchema": { "type": "object" },
  "_meta": {
    "ui": { "resourceUri": "ui://example/home" },
    "openai/ui": { "entrypoints": [{ "type": "global" }] }
  }
}
```

Listing still requires a Verified or custom connector, an organization with access, and a user on the unified chat and Cowork experience.